**Q: I assumed only an Admin API key could pull organization cost reports from the Claude API. Do I really need one for my reporting script?**

No, an Admin API key is only one of two accepted credentials. The beta Get Cost By Dimension endpoint, `GET /v1/organizations/analytics/cost`, requires either an API key that has the `read:analytics` scope or an Admin API key. Your script can therefore authenticate with a key carrying `read:analytics` and still get the organization's cost in USD, broken out by dimension. If the key you plan to use is not an Admin API key, check that it has the `read:analytics` scope before you build on it.